**Q: I run a network operations team and we're drowning in alerts. What does UST offer telecoms that uses Claude?**

UST's telecom offering is UST IntelliOps. According to the UST case study on claude.com, IntelliOps uses Claude for two things: predicting cellular network failures and cutting alert noise for operations teams. UST is a global digital transformation company that builds and runs technology for telecoms, among other clients, and network operations is one of the problem areas it works on. IntelliOps is one of the client systems in which UST embeds Claude, and UST pairs Claude there with human approval steps and audit controls, as it does in healthcare and banking.